**Q: Can I get AI to help write the note about how I used AI? Does it have to be Claude, and how long will it take?**

You can, and it doesn't have to be Claude. Any AI tool can help you draft an AI diligence statement, the note that acknowledges AI's role in a project and your responsibility for the final output. Expect the process to take about 10 minutes. It works best when you arrive with specifics about the project and about your review process. Before you start, gather the tasks the AI performed, the checks you ran, and the changes you made.